The `/claim-chart` skill of Anthropic's litigation-legal plugin does more than list disputed patent claim terms. For each term that gets flagged, it instructs Claude to state the construction or constructions (readings of the term) under which the mapping to the target works, and those under which it fails. An existing Markman order on claim construction is applied. When claim construction briefing is underway, the chart is built under each side's proposed construction.